**Worked example: matching requests to Process Street tools in Claude**

The Claude marketplace listing for Process Street says that users can ask questions about their workflows, runs, tasks, users and data sets, and act on them safely. Among the activities it names are retrieving workflow details, inspecting run history, checking task status, updating form fields, triggering new runs and completing tasks. The example below follows a team lead through several requests and pairs each with the integration's tools (its named operations) whose names fit. The pairing is based on the tool names alone.

1. *"Which workflows do we have, and what tasks are in this one?"* This is a request for workflow details. The fitting names are `listWorkflows` and `listWorkflowTasksByWorkflow`.

2. *"Show me past runs, then open one."* Inspecting run history points to `listWorkflowRuns` and `getWorkflowRun`.

3. *"Where do the tasks stand?"* For task status, the relevant names are `listTasks`, `listTasksByWorkflowRun` and `getTask`.

4. *"Who is assigned?"* Two tools have assignees in their names, `listWorkflowRunAssignees` for a run and `listTaskAssignees` for a task.

5. *"Start a new run and hand it out."* The lead now moves from asking to acting. Triggering a run matches `createWorkflowRun`, and the assignment tools are `assignWorkflowRun` and `assignTask`.

6. *"Remove that run."* The tool with a matching name is `deleteWorkflowRun`.

These six requests touch all seven of the integration's workflow and workflow run tools and all six of its task tools.